**I inherited a service that calls an older Claude model through Claude Platform on AWS. How do I find out whether that model is going away, and what to switch to?**

Check Anthropic's model deprecations page:

https://platform.claude.com/docs/en/about-claude/model-deprecations

It lists all API deprecations together with the recommended replacements. Retirement is routine: Anthropic regularly retires older models as safer and more capable ones launch.

Before switching, check data retention if your organization has Zero Data Retention (ZDR) enabled on Claude Platform on AWS. A ZDR arrangement might not extend to every model. Covered Models, including Claude Opus 5.6, require 30-day data retention unless your organization qualifies to use them under ZDR, which your Anthropic account representative can confirm.